When one application talks to two models, a setting that is valid for the first can break calls to the second. Consider a service whose primary model is Claude Fable 5.2 in fast mode and whose second attempt goes to Claude Opus 4.8. Copying the Messages API request and changing only the model ID produces an error, since fast mode is not available on Claude Opus 4.8. The field responsible is `speed: "fast"`. Omit `speed` from the retry and from any other request still bound for Claude Opus 4.8.